**Q: My helper agent's very first clock line isn't zero. Shouldn't each helper's timer start when it's spawned?**

No, a non-zero first line is the intended behavior. In the Claude Cookbook notebook "Multi-agent teams under latency pressure and budgets" (Python, default model `claude-fable-5-1`), the clock belongs to the team and starts when the task starts. The smoke test output published on September 18, 2026 showed this. The lead's first line was `[elapsed 0s]`, it spawned four helpers at 4s, and each helper first saw `[elapsed 4s]`:

```
lead     [elapsed 0s] -> [elapsed 4s] -> [elapsed 5s] -> [elapsed 6s]
helper1  [elapsed 4s]
helper2  [elapsed 4s]
helper3  [elapsed 4s]
helper4  [elapsed 4s]
```

That output confirmed that helpers see the team's elapsed time rather than a clock of their own that begins at 0s.